**Q: Got HTTP 529 `compaction_unavailable` from the Claude Messages API. Do I need to change my request?**

Retry it. On the Claude Messages API (`POST /v1/messages`), `compaction_unavailable` means the compaction, which summarizes conversation content from `messages`, could not be completed for a transient server reason.

That makes it different from the compaction codes that come with HTTP 400, which point at something in the request. For example, `compaction_block_misplaced` means the `compaction` block is not the first block of the conversation or sits in a `system` message, and `compaction_incomplete_turn` means the request ends on an unfinished `assistant` turn. Read `error.details.error_code` to tell them apart.